**Q: I'm pretty new to Linux. I opened Cowork in the Claude desktop app and got "Claude doesn't have permission to use virtualization (/dev/kvm)". How do I give it permission?**

Add your user account to the `kvm` group. Open a terminal and run:

```bash
sudo usermod -aG kvm $USER
```

Then log out and log back in, and launch the app again.

Cowork, which does longer agentic work in the Claude desktop app, runs in a virtual machine on Linux (where the app is in beta), so it needs access to `/dev/kvm`. Join the group even on desktops that already give the logged-in user access to `/dev/kvm`: Cowork also needs `/dev/vhost-vsock`, and only members of the `kvm` group can open that.